Has everything stopped once an agent finishes pausing? Not necessarily. A self-hosted Claude Managed Agents server judges the pause from its own records of the agent's sessions, and work can continue outside those records. The follow-up step is to check your infrastructure directly for containers or pods that are still up, even after the agent's `status.type` has reached `paused`.